**Why a one-setting request gets six settings back**

A developer who sends only a model for a Slack channel still sees six settings in the response:

```json
{"settings": {"model": "opus"}}
```

This is the expected shape: no individual setting is required on the way in, and none is omitted on the way out. The full set is `enabled`, `instructions`, `model`, `environment_id`, `guest_policy` and `reply_mode`, which together are the settings of the Claude Tag API (beta, Claude Enterprise organizations only).